To see how Claude Cowork is being used across an organization, admins can look at usage analytics in the admin dashboard or get them through the Analytics API, and expanded OpenTelemetry support adds to those monitoring options. For control over connectors, there are granular connector permissions. Anthropic's webinar "Deploying Claude Cowork across the Enterprise — with PayPal" gathers these under the heading of monitoring and admin controls.